Leila maintains a wrapper library that other teams use to set Claude's GitHub access. Her error handler assumes that any rejection means a bad repository name, and it crashed when a 409 arrived.

The wrapper calls Update Bundle Repositories in the beta Claude Tag API, `POST /v1/organizations/claude_tag/bundles/{bundle_id}/repositories`, which replaces the repositories a Bundle grants Claude write or read-only access to. Besides repository-specific errors such as `repository_not_available`, this endpoint can return four more codes with status 400: `bundle_attachment_not_supported`, `bundle_on_call`, `cmek_not_ruled_out` and `cmek_operation_unsupported`. With status 409 it can return `slack_channel_set_up_settings_conflict`.

Each code is the value of `error.details.error_code` in the response body. Leila rewrites the handler to branch on that field instead of the status alone, adds cases for these five codes, and passes the exact code to the calling team.